A developer making a floor-plan annotation app asks Claude where the room labels are, then draws the results on a canvas whose origin sits at the bottom-left. Labels near the top of the plan get marked near the bottom, as though the picture were flipped vertically.

The cause is a mismatch of conventions. Coordinates that Claude returns through the Claude API use the standard image convention. The origin `(0, 0)` is the top-left corner, x grows toward the right, and y grows downward. A small y value therefore means a point close to the top edge.

He can draw on a surface with a top-left origin, or flip y in his own Python code:

```python
canvas_y = image_height - y
```

Here `y` and `image_height` must describe the same image. Claude's values refer to the image after it is resized, so he pre-resizes or rescales first.